# Decision guide: preparing a List Service Accounts request in the Claude API

A call to `GET /v1/organizations/service_accounts` lists the service accounts in your organization. Four choices shape the request.

**Which credential should I send?** Only one kind works: an OAuth access token with the `org:admin` scope. Admin API keys are not an option for this endpoint.

**Where do I get that token?** Two routes exist. Running `ant auth login --scope org:admin` produces one through a login with the `ant` command. A workload identity federation rule, often shortened to WIF, is the other route. Either way, the token goes in the `Authorization` header after `Bearer`.

**Do I need a version header?** The `anthropic-version` header is an optional string here. The reference request includes it with the value `2026-10-21`:

```bash
curl https://api.anthropic.com/v1/organizations/service_accounts \
    -H 'anthropic-version: 2026-10-21' \
    -H "Authorization: Bearer $ANTHROPIC_API_KEY"
```

In this command `$ANTHROPIC_API_KEY` must contain the `org:admin` OAuth access token, whatever the variable's name suggests.

**Is the plain request enough, or do I need query parameters?** It depends on what you want to see.

- To check accounts created recently, the plain request is often enough, because results arrive newest first by creation time and the first page holds up to 20 by default.
- To see archived accounts too, add `include_archived=true`, since they are excluded by default.
- To get larger pages, raise `limit` as far as 100.
- To continue past the first page, send the previous response's `next_page` cursor as `page`.